# Decision guide: restricting how Claude Code connects on managed machines

Claude Code offers separate managed settings for limiting the service, the sign-in, and the organization. Start from what you need to control.

**You want to limit which service reaches Claude.** Set `allowedProviders` (Claude Code v2.1.285 or later). Left unset, any provider is usable.

```json
{
  "allowedProviders": ["anthropic", "bedrock"]
}
```

The check runs at startup, at login, and at the session's next contact with the API, which means a mid-session switch to an unlisted provider is also turned away. The refusal message says what selected the provider and how to continue.

**You want Anthropic's own API, but only certain sign-ins.** The `"anthropic"` value permits the Anthropic API on Anthropic's own host, whether the developer uses a claude.ai sign-in, a Console sign-in, or an API key. To narrow the sign-in as well, combine it with `forceLoginMethod` or `forceLoginOrgUUID`.

**You want to choose which Enterprise Admin Console organizations the machine trusts.** Set `allowedAdminConsoleOrgUUIDs` (v2.1.336 or later, unset by default) to one UUID string or an array of UUID strings. The machine accepts settings from those organizations at sign-in and refuses a sign-in to any other Enterprise Admin Console organization. Don't pick this key to restrict claude.ai or Claude Console logins, because it leaves them alone.

```json
{
  "allowedAdminConsoleOrgUUIDs": ["xxxxxxxx-xxxx-xxxx-xxxx-xxxxxxxxxxxx"]
}
```

**Your Enterprise Admin Console developers rely on `ANTHROPIC_API_KEY`, `ANTHROPIC_AUTH_TOKEN`, or `apiKeyHelper`.** The force-login settings are the wrong fit here, since `forceLoginOrgUUID` and `forceLoginMethod` block those credentials. Remove both and list the developers' organizations in `allowedAdminConsoleOrgUUIDs`.